**Inspecting one HTTP URL under two versions of MCP**

A developer who points the MCP Inspector at the same HTTP URL twice can see different controls and different traffic in several tabs, even though the transport has not changed. The cause is the 2026-07-28 revision of the Model Context Protocol, whose changes were large enough that the Inspector distinguishes behavior before it (legacy) from behavior as of it (modern). That choice is made per server, separately from the transport, and the Inspector calls it the protocol era.